Clue-writing agents at a crossword publisher used to reach more of the network from their sandboxes than the editors wanted. After an upgrade, the team tightened that by switching on the egress gateway. A separate problem now forces a return to the earlier version.

A rollback of self-hosted Claude Managed Agents starts the old release from its pre-upgrade configuration files, which were written before the gateway was on. Turn the egress gateway on in those old files too, or the sandboxes get their earlier network access back. The files are the old values files on Kubernetes, or `.env` and `compose.config.yaml` in the old Compose directory on Docker Compose.

TLS for the egress gateway is handled differently: if it was added since the upgrade, undo it while the new release still runs.